The Port IO plugin for Claude, according to its Claude marketplace listing, lets users query services, dependencies and ownership using natural language. The listing also says that users can analyze scorecards and service health through the plugin. Port IO is the plugin that links Claude directly to Port's context lake and software catalog.